**Q: I'm weighing up Clarity Insights Skills - Automations.app for our team. My guess is that it goes well beyond heatmaps and gets into funnels, errors and exports too. Have I got that right?**

That is right. The Claude marketplace listing for Clarity Insights Skills - Automations.app names heatmap confidence as only one of the areas that its 17 Microsoft Clarity skills cover. According to the listing, the others are behavioral metric contracts, click and scroll diagnosis, conversion maps, content and user intent, performance and script errors, funnel evidence, cohort mix, export limits, and consent-aware CRO decisions. All three topics in your question appear there, as funnel evidence, performance and script errors, and export limits.